Businesses that want outside help adopting Anthropic's commerce agent blueprints can turn to what Anthropic calls its solutions and ecosystem partners. The partners' role, carried out together with Anthropic, is to enable clients and merchant communities to put the blueprints for Claude-based commerce agents to use. Anthropic names three of them as examples: Accenture, Mastercard and Visa.